An instructional coach plans to sit in on a new teacher's science lesson and wonders whether the materials the teacher generated include anything for recording what students do during class.

They should, if the lesson came from `k12-lesson-plan-creation`, one of the skills included with Claude for Teachers. The skill's output contract says every lesson package has two teacher-facing documents. The first is the lesson plan, which follows the section structure of the skill's subject file. The second is the observation template.

The observation template covers five things: how to use it, the look-fors, the anticipated misconceptions, room to note what each student did, and the exit-ticket sort, which places students' end-of-lesson responses into buckets. Both documents are part of every package, unlike student materials, which appear only when students hold a printed page.